When new documents arrive or another column is needed, the column definitions from an earlier review can be edited and re-run rather than rebuilt. That reuse is possible because the tabular-review skill, in the corporate-legal plugin of Anthropic's claude-for-legal repository, saves them beside the output. Claude must show them to the user and obtain confirmation before dispatching parallel sub-agents across the documents. The file is `.review-schema.yaml`, and a re-run can load it:

```
/corporate-legal:tabular-review --schema .review-schema.yaml --docs ./vdr/02-Contracts/
```